**Which client path and header a Rust compaction request needs**

A Rust developer who wants compaction on a Claude API conversation has to opt in to a beta. Three pieces are involved. The call is sent with `client.beta().messages()`. The request type is imported from `anthropic::types::beta::messages`, where `MessageCreateParams` keeps its plain name with no `Beta` prefix. Finally, the request carries a beta header, which the SDK doesn't attach automatically when a beta field is set. For compaction, that header is `compact-2026-01-12`:

```rust
let params = params.add_beta("compact-2026-01-12");
let message = client.beta().messages().create(&params).await?;
```